**Q: How does Claude actually talk to Airflow with the Astronomer Data Agents plugin? Does an MCP server come with it?**

Yes, one is included. The Astronomer Data Agents plugin in the Claude marketplace ships with an Airflow MCP server, where MCP (Model Context Protocol) is the means of connecting Claude to an outside tool. The plugin's listing says that this server provides full REST API integration with Apache Airflow, and it names four areas: managing DAGs (Airflow's pipeline definitions), triggering them, reading task logs, and monitoring system health. For terminal work, the plugin also supplies a separate CLI tool called `af`.